**Q: If Claude Desktop crashes in the middle of a coding job, do I have to start over? We're on a third-party deployment with our own model provider.**

Not in a local Code session. Claude Desktop v19.56994.1, released December 22, 2026, added crash recovery for local Code sessions in third-party (3P) deployments. If the app crashes while Claude is working, Claude continues when you reopen the session.

Two side effects come with it. Claude may repeat the step that the crash cut off, so that step can run a second time. It also uses your model provider without asking first, which means that reopening the session is enough to set it going again.